A solo founder wants help mapping her company's crypto transactions to accounting entries and asks what she must set up first. For the tres-erp-rule-suggestions skill in the TRES Finance plugin, there are two prerequisites. Claude Code must be installed and working, and a tres-finance MCP server must be configured and connected to the target organization. That server provides GraphQL access to the Tres Finance API.

The server matters because all data fetching, validation and rule application go through it; no scripts or database access are required. The skill's first step validates the connection and identifies the organization:

```graphql
query { viewer { orgName displayName organizationSettings { calculateCostBasisByInternalAccount costBasisStrategy } } }
```

If the MCP server is not connected or the organization doesn't match, the skill tells Claude to ask her to reconnect.